**Capping output length in MCP sampling**

Every completion that a Model Context Protocol (MCP) server requests from the client's language model needs an upper limit on generated tokens. The server cannot leave the limit out, and the client cannot disregard it, because the specification uses MUST for the client's side. The limit is the `maxTokens` parameter of a sampling request. This holds in protocol version `2026-07-28`, which also deprecates sampling and points existing implementations toward direct use of LLM provider APIs.